`Request` and `MessageCreateParamsNonStreaming` are the two types that Anthropic's Python SDK uses to describe an entry in a Message Batch. `Request` comes from `anthropic.types.messages.batch_create_params` and pairs a `custom_id` with `params`. `MessageCreateParamsNonStreaming` comes from `anthropic.types.message_create_params` and holds the Messages API parameters. A list of `Request` entries is passed to `client.messages.batches.create`, which creates the batch on the Message Batches API.

```python
import anthropic
from anthropic.types.message_create_params import MessageCreateParamsNonStreaming
from anthropic.types.messages.batch_create_params import Request

client = anthropic.Anthropic()

message_batch = client.messages.batches.create(
    requests=[
        Request(
            custom_id="my-first-request",
            params=MessageCreateParamsNonStreaming(
                model="claude-opus-5-6",
                max_tokens=1024,
                messages=[{"role": "user", "content": "Hello, world"}],
            ),
        ),
    ]
)

print(message_batch)
```